**Questions and answers on Agent Skills and its home**

**Where is the Agent Skills standard housed?**
Its home is the Agentic AI Foundation. Anthropic donated the standard to that foundation and announced the donation on Oct 22, 2026.

**How does the Linux Foundation relate to this?**
The Agentic AI Foundation operates under the Linux Foundation. Anthropic summarized the move this way: "We donated the open standard to the foundation under the Linux Foundation."

**Does the Agentic AI Foundation house anything besides Agent Skills?**
Yes. The Model Context Protocol has its home there as well, which puts it and Agent Skills under one foundation.

**What is Agent Skills for?**
It is an open standard through which agents receive specialized knowledge and workflows.

**What does a single skill consist of?**
Each skill is a folder. The folder contains a SKILL.md file, and that file teaches an agent a task.

**Can a skill folder hold more than SKILL.md?**
It can. Any scripts or reference material that the agent needs are kept in the folder alongside the SKILL.md file.

**Which file name should a person look for in a skill folder?**
The file to look for is SKILL.md, since the Agent Skills standard describes a skill as a folder with that file in it.